Printing a Claude Opus 5.6 response's thinking separately from its answer in Ruby means treating two block types differently. Blocks of type `:text` are read through `block.text`, while blocks of type `:thinking` are read through `block.thinking`. On the request side, the Anthropic Ruby SDK asks the Claude API for adaptive thinking with the argument `thinking: { type: "adaptive" }`.

```ruby
message = client.messages.create(
  model: :"claude-opus-5-6",
  max_tokens: 16000,
  thinking: { type: "adaptive" },
  messages: [{ role: "user", content: "What is the capital of France?" }]
)

message.content.each do |block|
  case block.type
  when :text then puts block.text
  when :thinking then puts block.thinking
  end
end
```